`anthropic_telemetry_destinations` is a data source in the Anthropic Terraform provider, which is in public beta and may have breaking changes as development continues. The data source returns telemetry destinations, the registered OTLP/HTTP endpoints to which the API delivers telemetry such as traces, in a read-only attribute list called `items`. The provider's only official source address is `anthropics/anthropic`.

```hcl
data "anthropic_telemetry_destinations" "all" {}
```